**Q: I captured the raw request bodies from a Claude API conversation. How do I find out whether my app is editing earlier turns between requests?**

Use `prefix_diff.py`, the Python script in the preserved-thinking migration workflow. On models with preserved thinking, such as Claude Fable 5.1 and Claude Haiku 5.5, each `thinking` block's `signature` records the system prompt, tools and earlier messages, so changing already-sent content invalidates later reasoning. The script walks a captured conversation and compares every request with the one that follows it, looking for those edits. Give it a `.jsonl` file holding one conversation, with one request body per line in send order:

```text
python3 shared/preserved-thinking-migration/prefix_diff.py captures/conversation-0001.jsonl
```